**Two of my services edit the same Managed Agents memory. Is there some compare-and-swap so one doesn't clobber the other?**

Yes, on updates. UpdateMemory in Claude Managed Agents (beta), `POST /v1/memory_stores/{memory_store_id}/memories/{memory_id}`, accepts an optional `precondition` based on the SHA-256 hash of the memory's content:

```json
{
  "content": "Revised notes",
  "precondition": {"type": "content_sha256", "content_sha256": "<hash of the content you expect>"}
}
```

If the hash doesn't match, the request returns `409` with `memory_precondition_failed_error`. Your service can then read the memory again and redo its edit against the current text.

`update` is the only memory operation that takes a `precondition`. Create has a separate `409`, `memory_path_conflict_error`, for an occupied path, so check the error type and not only the status code.